**The folder named exactly `https_pivot.claude.ai_0`**

On Windows, a folder called exactly `https_pivot.claude.ai_0` inside an `IndexedDB` folder contains a Claude for M365 store in the newer format, as opposed to the older pair of `.indexeddb.leveldb` and `.indexeddb.blob` folders. During a swap, where an administrator copies an earlier store in to recover chats and skills, this folder has to be renamed with `.bak` first. If it keeps its name and the earlier store's folders land next to it, the WebView2 runtime can delete that newer-format store the next time the Claude pane opens.